**Seven platforms and ZDR eligibility**

Seven platform entries carry a stable label for one Claude agent pattern: Microsoft Foundry, Claude Platform on AWS, Amazon Bedrock, Bedrock's bedrock-runtime, the Claude API, and Claude Models on Google Cloud in both its Google-managed and Anthropic-managed forms. The same pattern qualifies for zero data retention, abbreviated ZDR, although Covered Models are subject to restrictions. The pattern in question is thinking across tool calls, taught in Anthropic's tutorial "Build an agent that thinks across tool calls."